**Q: I assumed older copies of my MCP App widget were just frozen leftovers on screen. Can they still talk to Claude?**

They can. Every live copy of an MCP App widget in a Claude conversation operates independently, and each one can send messages and model-context updates. A model-context update is data that the widget makes available for Claude to read through a tool call; it does not travel with the user's message. Since Claude mounts a new iframe for every tool call that renders the widget and leaves the earlier ones running, a cart rendered three times gives you three separate senders. To silence the older copies, your code must short-circuit their message and model-context calls once they learn that a newer instance exists.